**feature-risk-assessment: the message for thin research coverage**

The feature-risk-assessment skill in the product-legal plugin of Anthropic's claude-for-legal repository gives Claude set wording for when a legal research query returns few or no results. The message reports the result count and the tool, then offers four options:

```
The search returned [N] results from [tool]. Coverage appears thin for [regime / precedent]. Options: (1) broaden the search query, (2) try a different research tool, (3) search the web — results will be tagged `[web search — verify]` and should be checked against the issuing authority before relying, or (4) flag as unverified and stop. Which would you like?
```